**I reconcile three sources for one organization in Claude for Government: the tenant Analytics page, the org admin Analytics page, and the Analytics API. Which should agree?**

The tenant page and the API should. For the same UTC days, an organization's requests, tokens, and any estimated spend on the **Analytics** page (beta) in the tenant admin portal match its Analytics API totals. Check that both sides cover identical UTC days before comparing.

The **Analytics** page in the organization admin portal is the one that can show different figures. A gap between that page and the tenant page doesn't by itself mean that the tenant figures are wrong.